**Q: Building a runbook. What's the list of things to check when an MCP tunnel proxy in Claude Enterprise logs `tls handshake failed` per request?**

A line that repeats for each request means that Anthropic rejects the proxy's certificate. Check each of four causes:

1. The certificate authority (CA) isn't active on the tunnel.
2. The route name contains an underscore, which a wildcard certificate doesn't cover.
3. The server certificate has expired.
4. A certificate that you supply yourself misses a requirement.

Add a note to the runbook that a single `tls handshake failed` line during a reconnect is expected and doesn't trigger these checks. Note as well that a research preview tunnel must be on release 3.0.0 or later for the steps to apply.